An early cache write is wasted in several recognizable situations on the Claude API. Real requests may already arrive within the cache lifetime (TTL) of each other, so the first warms the entry and the rest hit it. The prefix may be tiny or under the cacheable minimum. It may differ for every user or request. Or there may be dozens of candidate prefixes, each a ~1.25× write that could cost more than the speedup is worth. In any of these four cases, leave out the `max_tokens: 0` pre-warm.